**Q: Our internal proxy already authenticates outbound requests to Google Cloud. Can I stop the Anthropic Python client from adding its own token?**

Yes, with `skip_auth=True`. On `AnthropicGoogleCloud`, the Anthropic Python SDK client for Claude Models on Google Cloud (Anthropic managed), the `skip_auth` argument exists for pre-authenticated proxies. It skips token attachment, which leaves authentication to your proxy.

Two limits apply. The option has no environment variable, so it must be set as a constructor argument. It is also mutually exclusive with the credential arguments, meaning you can't combine it with `token_provider` or `credentials`. To send requests to the proxy's address, use `base_url` (or `ANTHROPIC_GOOGLE_CLOUD_BASE_URL`), which overrides the derived gateway URL for every route.